**Which attributes in the Security posture OCSF mapping should I recheck for OCSF 1.7.0 or 1.9.0?**

Anthropic's mapping of Compliance API Security posture activities targets OCSF (Open Cybersecurity Schema Framework) 1.6.0, and two later versions touch attributes that it uses. The first is `metadata.uid`, which holds the activity's `id` in the 1.6.0 mapping. In OCSF 1.7.0, `metadata.uid` identifies the OCSF event itself, and `metadata.original_event_uid` holds the identifier from the source. The second is `actor.app_name`, which the mapping fills from `actor.service` for a `system_actor` only. OCSF 1.9.0 deprecates it in favor of `actor.application`. Treat these two as examples, and check the other mapped attributes against your version too.